During a hackathon, Arjun needs a public web address for the server running on port 3001 of his laptop so that Claude can reach it, and he has no time to deploy anything.

A `cloudflared` tunnel solves this for a local MCP App, meaning an interactive UI served by a Model Context Protocol server. Claude on the web and Claude Desktop support MCP Apps, and local development requires exposing the server to the internet. Arjun leaves his server running and, in a separate terminal, runs:

```bash
npx cloudflared tunnel --url http://localhost:3001
```

The command generates a URL, which he copies. He must then append `/mcp`, the path where the server listens, giving something like `https://random-name.trycloudflare.com/mcp`. That full address is what he adds to Claude as a custom connector. The tunnel command itself takes the address without `/mcp`.